Does the choice of Claude model decide whether old tool results and thinking blocks can be cleared server-side? It does not, because the Messages API offers this capability for all models, from `claude-haiku-4-5-20251001` and `claude-opus-4-5-20251101` to `claude-mythos-5-2`. What holds for each of them is the beta label. The capability is context editing, requested on `/v1/messages` with `context_management` and the beta header `context-management-2025-06-27`.